**Q: I'm the only person with write access to my repository. I figured the Claude Approvals starter policy where Claude approves would suit a solo maintainer. Can I enforce it?**

Not yet. Claude Approvals has two starter policies for its GitHub pull request check, "Let Claude approve when Code Review passes" and "Keep two people on each change", and you need two people with write access before you enforce either one. Both require two people on a change under `.claude/`, even the policy that lets Claude approve other changes.

That folder includes the policy file itself, `.claude/approvals.yml`, so an edit to the policy also takes two people once it's enforced. Give a second person write access before you move out of observe mode, the starting mode in which the check shows what the policy would decide and normally counts as passing.